**Bug or expected? I fixed a helper agent yesterday, and the agent that hands it work acts as though nothing changed. The reference has no version number in it.**

Expected. With Claude Managed Agents (in beta), updating an agent never touches other agents that name it in the `predefined_agents` list of `subagents` or `workflows`. Your delegating agent keeps pointing at the earlier version of the helper. Leaving out `version` doesn't create a floating reference: it resolved to the latest version when the reference was set, and later versions aren't followed. To pick up yesterday's fix, update the delegating agent itself so that its list references the helper's new version. Repeat that for every agent that lists the helper.